php-lsp, Anthropic's Claude Code plugin for the PHP language server Intelephense, lets Claude Code use four features in PHP files: go-to-definition, find references, hover information, and diagnostics. Two conditions apply. The plugin has to be enabled, and the `intelephense` command has to be on the user's `PATH`. When both are met, Claude Code can use all four features.